**Why a cloud session stayed asleep after a restart**

A Claude Code cloud session that never woke up after its container restarted matched the behavior restored on October 7, 2026. If the restart dropped a scheduled task or a pending `/loop` wakeup, Claude received no notice of the loss and the session remained asleep. This came from version 2.1.293, which undid the fix that 2.1.290 had shipped for the same problem.